A backend developer at a small logistics company maintains a Python service that schedules deliveries. She wants better visibility into what the application is doing while it runs, and she wonders whether the Claude marketplace has a plugin for that job.

It does. The Logfire plugin, made by Pydantic and listed among the plugins in the Claude marketplace, exists to add Logfire observability to Python applications. Its listing describes its purpose in those terms and showed 1,199 installs.

Because her service is written in Python, it falls within what the plugin is for. To get it, she opens the plugin's page at https://claude.com/marketplace/plugins/logfire, checks that the maker is Pydantic, and installs it from there.